Zero in `usage.cache_read_input_tokens` tells a Claude API developer very little beyond the miss itself. It names no culprit, and it is all the evidence available when cache diagnostics, which compares one request with the previous one, is not in use. The drop occurs when a prompt's beginning stops matching a recent request byte for byte. That exact match is the condition on which prompt caching delivers its latency and cost savings.